# How to move sessions to a remote store with the Claude Agent SDK for Python

`SessionStore` is the SDK's adapter protocol for session transcripts, introduced in version 0.1.64 with the methods `append`, `load`, `list_sessions`, `delete` and `list_subkeys`. The SDK mirrors the transcript into the store. These steps assume an adapter already exists.

**1. Bring over existing sessions.** Call `import_session_to_store()`, which version 0.1.65 added. It replays a session saved on local disk into any `SessionStore` adapter, which is the path for migrating from local storage to a remote store.

**2. Make listing cheap.** Version 0.1.65 also added `SessionStore.list_session_summaries()`, an optional protocol method, and the helper `fold_session_summary()`. They target list views that cost O(1) per session. The benefit depends on the store keeping summary sidecars, which are summaries maintained at append time. Such a store can answer `list_sessions_from_store()` without loading full transcripts, and listing N sessions takes 1 round-trip instead of N.

**3. Choose when frames are written.** Version 0.1.73 added `session_store_flush` to `ClaudeAgentOptions`. It accepts `"batched"` or `"eager"`.

```python
from claude_agent_sdk import ClaudeAgentOptions

options = ClaudeAgentOptions(session_store_flush="eager")
```

Under `"eager"`, the transcript mirror hands frames to `SessionStore.append()` in near-real-time and does not hold them for the flush at the end of the turn. Select it for a UI that tails a session live, for resuming a session from another process, or for durability when a process crashes.

All three steps together require version 0.1.73 or later.